`transcripts[].item_id`, `transcripts[].user_profile_id` and `derived_data_object_keys` are fields of the Safety Case file, the JSON that Anthropic writes to request an investigation in Enterprise Frontier Safeguards (beta). `item_id` is the message's ID, equal to the `id` of the Messages API response, for example `msg_01XFDUDYJgAACzvnptvVoYEL`. `user_profile_id` is the user profile that sent the message, and Anthropic can omit the key even if you sent a profile. `derived_data_object_keys` holds the object keys of extra files Anthropic adds about the case, or an empty list if none exist.